**`--append-subagent-system-prompt` in Claude Code**

The `--append-subagent-system-prompt` flag appends custom text to the end of every subagent's system prompt, including nested subagents. The one exception is a forked subagent, which reuses the conversation's own prompt and so doesn't get the text.

```bash
claude -p --append-subagent-system-prompt "Cite file paths in every answer" "query"
```

It applies only in non-interactive mode with `-p`, where Claude Code answers the query and exits, and it requires Claude Code v2.1.205 or later.